**How much of my MEMORY.md does Claude Code actually read when a session starts?**

Only the first 200 lines or the first 25KB, whichever limit the file reaches first. `MEMORY.md` is the index file for Claude Code's auto memory, and those two numbers are its read limits. Anything beyond the cutoff is dropped every time the index is read, so a note on line 205 stays in the file but never loads. The size limit matters as much as the line count: an index with fewer than 200 lines still gets cut off if those lines add up to more than 25KB. YAML frontmatter and block-level HTML comments are stripped before loading, and since v2.1.211 they don't count toward either limit.